**Removing zoom from a desktop agent**

If your computer use executor has no implementation for zooming, Claude should not be offered that action. Leaving it unmentioned is not enough on the Claude API, because all 17 members of the computer toolset are on unless switched off, and `zoom` is no exception. The switch is the entry's optional `configs` map:

```json
{
  "type": "computer_toolset_20260801",
  "configs": {"zoom": {"enabled": false}}
}
```